# Questions and Answers on Zoom Apps SDK Authorization, Messaging and Cleanup

These answers come from the Zoom Apps SDK events reference in the zoom-apps-sdk skill of the partner-built Zoom plugin, a Claude plugin in the anthropics/knowledge-work-plugins repository on GitHub. In the code, `zoomSdk` is the object imported from `@zoom/appssdk`.

**How does an app learn that In-Client OAuth has finished?**
It listens for `onAuthorized`. The event carries `code` and `state`, and the app forwards the code to its backend to exchange it for a token.

**What tells an app that a second instance of itself has connected?**
The `onConnect` event fires when another app instance connects.

**How is a message from a connected instance read?**
Messages arrive through `onMessage`. The handler obtains the data by calling `JSON.parse(event.payload)`.

**Is there an event for Collaborate mode?**
Yes. `onCollaborateChange` fires whenever the state of Collaborate mode changes.

**When is an immersive or camera rendering context available?**
The Layers event `onRenderedAppOpened` signals that such a context has opened. The example handler logs a readiness message:

```javascript
zoomSdk.addEventListener('onRenderedAppOpened', (event) => {
  console.log('Rendering context ready');
});
```

**How does an app stop receiving an event?**
It stores the handler in a variable at registration time and later hands that same function to `removeEventListener`, along with the event name. The reference demonstrates the pattern with `onMeeting`, where `...` stands for the handler body:

```javascript
const handler = (event) => { ... };
zoomSdk.addEventListener('onMeeting', handler);

// Later, remove it
zoomSdk.removeEventListener('onMeeting', handler);
```